**Briefing: Claude for Manufacturing**

*What it is.* Claude for Manufacturing is a plugin that Anthropic launched on November 12, 2026. It contains 17 skills and four connectors, and it helps manufacturers draft quotes, quality reports and supplier requests from the systems they already run. The work it covers ranges from pricing a new job to diagnosing a stopped machine.

*The problem Anthropic describes.* Manufacturing teams, Anthropic says, can spend much of the day gathering information. As support, the launch announcement cited a 2025 Manufacturing Leadership Council survey in which 79% of manufacturers said they enter data manually.

*The skills.* Skills are the parts of the plugin that run particular tasks or processes. The 17 of them fall into six areas: sales, quality, operations, supply chain, design and setup. Some handle one task. Others run several tasks in order, which lets Claude carry a job through a series of steps until a person needs to review it.

*The connectors.* Connectors link Claude to a manufacturer's own records. The four in this plugin reach:

- Autodesk Fusion
- Infor
- Microsoft 365
- Oracle NetSuite

*What may change.* Anthropic calls the skills a starting point. Organizations can build on them to fit their specific operations, and Anthropic said at the November 2026 launch that it planned to add new manufacturing skills over time.